**What changes, and in what order, when `v1alpha1` is retired**

First the GKE cluster has to serve the old and new APIs side by side. Each environment's sandbox values file is edited next, and each environment is then switched over. After that, all objects are stored in the new version, the new version is recorded as the only stored one, and owner references are updated. Checking the migration comes afterwards. Those six ordered steps make up the move of self-hosted Claude Managed Agents sandboxes from Agent Sandbox `v1alpha1` to `v1beta1`.